An academic lab or non-profit research group that wants a Claude Team subscription at a reduced price can apply for the Claude Team plan for scientists. The group has to be verified first, and the final price is confirmed only after that verification step during sign up. Availability is restricted, since the discounted pricing goes to a limited number of groups, and the offer is subject to its own terms.